# Two black screens in Zoom Client View, compared

Client View is the full-page mode of the Zoom Meeting SDK for Web, driven through a global singleton named `ZoomMtg`. The `zoom-meeting-sdk-web-client-view` skill, part of the partner-built Zoom plugin in Anthropic's `knowledge-work-plugins` repository, describes two failures that look alike to a user: both can leave a black area where the meeting should be. Their causes and fixes differ.

| | Overlay problem | Join payload problem |
|---|---|---|
| Setting | Single-page app built with React or Next | A call to `ZoomMtg.join()` that succeeds only partially |
| What appears | A blank or black area, or the app's own shell | A black screen |
| Further clue | The meeting UI is missing after the join | Console errors like `Cannot read properties of undefined (reading 'toString')` |
| Remedy | Make `#zmmtg-root` occupy the viewport, above other fixed elements | Sanitize the optional fields before calling join |

In the first case the Zoom interface can be rendering behind the app's layout, so it exists but is hidden. The remedy concerns the position and stacking of `#zmmtg-root`, the main meeting container. The SDK adds that element to the page automatically, along with `#aria-notify-area`, which carries accessibility announcements. The skill warns against creating or removing either one by hand, so the overlay fix changes how the container is styled and leaves the elements themselves to the SDK.

In the second case the trouble lies in the data handed to the SDK. A `toString` error on `undefined` after a partial join points to the optional fields of the join payload, and those fields need cleaning before `ZoomMtg.join()` is called.